`managed-agents-2026-04-01` stands alone on the list of required beta headers for async tools in Claude Managed Agents. There is no second, async-specific header listed beside it. Async tools are a beta feature on select models that lets an agent respond to messages while its tool calls run. They are turned on per session, by setting `async_tools` to `{"type": "enabled"}` when the session is created.